Organization scope lets a personal or service account key for the Claude API work in several workspaces. Because the key isn't fixed to a single workspace, every Claude API request made with it has to name one in the `anthropic-workspace-id` header. In this example, `YOUR_WORKSPACE_ID` stands for the ID of the target workspace:

```http
POST /v1/messages
Authorization: Bearer YOUR_API_KEY
anthropic-version: 2026-10-21
anthropic-workspace-id: YOUR_WORKSPACE_ID
content-type: application/json
```